**`--catalog <path>` in the MCP Inspector**

`--catalog <path>` points the Model Context Protocol (MCP) Inspector at its catalog, the Inspector's own server list. The file is writable, can be edited in the web UI, and is intended for your own working set of servers. The default is `~/.mcp-inspector/mcp.json`, or the `MCP_CATALOG_PATH` environment variable. If the file is missing, the Inspector creates it and seeds it with initial contents.

```bash
mcp-inspector --catalog ./my-servers.json
```